**Rendering rich previews when the agent offers choices**

Camille designs a web tool in which an agent asks users to choose between layout options, each with a small preview. Her front end renders HTML, and she has been converting preview text herself. The tool uses the Claude Agent SDK for TypeScript and its AskUserQuestion tool.

Version 0.2.69 added the `toolConfig.askUserQuestion.previewFormat` option, which configures the content format of the `preview` field on AskUserQuestion options. The accepted values are `'markdown'` and `'html'`:

```ts
toolConfig: { askUserQuestion: { previewFormat: 'html' } }
```

That release also exposed the `preview` field and the `annotations` output in the public SDK types, so Camille needs no type definitions of her own for them. If she restricts built-in tools with the `tools` option, she must include `'AskUserQuestion'` in that list to enable the tool.